**The tool-free reviewer agent in the road trip planner**

The reviewer agent in the road trip planner quickstart (anthropics/claude-quickstarts) has no tools. Its toolset is deny-by-default, and its prompt says the same:

```
default_config: {enabled: false}
```

Three reasons are given in the quickstart's `CLAUDE.md`. The review must come from the planner's draft alone, a poisoned draft must have no tool to reach, and the UI rail must not fill with a second agent's curl calls.